**Q: How can I tell when our Slack got hooked up to Claude, or unhooked? We're on Enterprise Grid, if that matters.**

Check the Compliance API activity feed for two types tied to Claude in Slack. `slack_workspace_claimed` is recorded when a Slack workspace or an Enterprise Grid organization is connected to your organization, and `slack_workspace_claim_revoked` is recorded when it is disconnected. Despite "workspace" in the names, both cover Enterprise Grid organizations as well.

```
GET /v1/compliance/activities?activity_types[]=slack_workspace_claimed&activity_types[]=slack_workspace_claim_revoked
```